Rosa owns a small bakery and reads all her mail in the Outlook app: wholesale orders arrive at a Gmail address, and supplier invoices come through an IMAP account from her web host. She would like Claude to summarize long order threads there.

Claude for Outlook, the add-in that brings Claude into the Outlook inbox and calendar, cannot serve either account. It does not support Gmail, Yahoo, iCloud, IMAP, or POP accounts, even when they are opened in Outlook. The requirement concerns where the mailbox is hosted: it must be on Exchange Online through Microsoft 365. Mailboxes on Exchange on-premises are also unsupported.

To use the add-in, Rosa needs an Exchange Online mailbox and a supported client, such as Outlook on the web, or Outlook on Windows or Mac with a Microsoft 365 subscription.